A project coordinator on a research desk is planning the order of work for a new stock report and asks what has to exist before anyone can draw the charts.

In the initiating-coverage skill from Anthropic's anthropics/financial-services repository, Task 4 (Chart Generation) depends on four required inputs, and each one feeds a stated number of charts:

- The company research document from Task 1 supplies 9 charts.
- The financial model from Task 2, with all 6 tabs, supplies 8 charts.
- The valuation tabs that Task 3 adds to the model supply 6 charts.
- Access to external market data supplies 2 charts.

Together these counts come to 25, the size of the required chart set. The coordinator therefore schedules research, modeling and valuation first, arranges market data access, and only then books the charting step.